**I figured the prefix check diffs each call against my previous call, so an edit only hurts once. Why does my second retry on Claude Sonnet 5.6 still fail?**

Your previous call isn't part of the comparison. For each thinking block, the API takes what precedes it in the current request (`system`, `tools`, earlier messages) and compares that with what the block's `signature` recorded when Claude produced it. While your edit stays in place, the block is invalid on every request that sends it.

Content is all the check looks at. Sessions, IDs, and users are ignored, so the same content passes in a brand-new request or in a fork of the conversation. This holds for every model with preserved thinking.